**Breezy HR MCP (Claude marketplace plugin)**

Breezy HR MCP is a plugin listed on the Claude marketplace. It connects Claude to Breezy so that a user can manage a hiring workflow, and the range it covers runs from job creation to reporting on hiring activity. The listing opens with the line "Turn a conversation with Claude into actual work" and carries an "Add to Claude" link.